**Where Claude Cowork gets postmortem evidence**

A postmortem needs two records: what people said and decided during the incident, and when alerts fired and who responded. Claude Cowork reaches these systems through connectors, added one per tool, with the user deciding what permissions and access Claude has. Channel timestamps, decisions, and status updates come through the Slack connector. Paging details, the alert timeline, and the acknowledged and resolved times come through the PagerDuty connector.